Before an scVI model is trained on a raw single-cell file, the data is validated and prepared. Anthropic's Bio-Research plugin shows how in the example workflow of its scvi-tools skill. Validation runs with the `--suggest` flag:

```bash
python scripts/validate_adata.py raw.h5ad --batch-key batch --suggest
```

Preparation, which covers quality control and highly variable gene (HVG) selection, uses a value of 2000:

```bash
python scripts/prepare_data.py raw.h5ad prepared.h5ad --batch-key batch --n-hvgs 2000
```

Training then selects scVI through `--model scvi`:

```bash
python scripts/train_model.py prepared.h5ad results/ --model scvi --batch-key batch
```